If every normative requirement in a Model Context Protocol (MCP) proposal deals with matters such as client rendering or implementation internals, none of its requirements is observable at the protocol level. Such a SEP does not have to supply a conformance scenario, the test otherwise merged into the conformance repository before `Final` status. This is the exemption for SEPs with only not-protocol-observable requirements, set out in SEP-2484, created 2026-03-27.